**The all-three rule for MCP tunnel server certificates**

The pass rule for your own server certificate on a Claude Enterprise MCP tunnel requires three OpenSSL results together. Trust is the output `tls.crt: OK`. Hostnames means a `DNS:` entry for each route's hostname or the wildcard for your tunnel domain. Key is the output `key matches` with no passphrase prompt. If a result is missing, compare both certificates with the certificate requirements, and issue a server certificate that passes.